**Preserved thinking and the trip back from a fallback model**

Preserved thinking is the Claude Platform topic to consult before moving a conversation from a fallback model back to the model first requested. On that return, the requested Claude model reads the thinking of both models: its own and that of the fallback model that answered the refused request. The exception is a set of model pairs that work only on the cloud platforms listed under Preserved thinking. The outbound direction differs, since no permitted fallback model can read the thinking of the model that declined.